**My system prompt is a constant string. All the dynamic context goes in the first user message instead, so I'm fine on Claude Haiku 5.5, right?**

Only if that message is never recomputed. Preserved thinking on the Claude API checks each replayed `thinking` block against `system` and every message before it, which includes the opening user message. Audit both places for values computed per request:

- date or time
- working directory
- account or user line
- git status
- memory or instruction files re-read from disk
- feature flags
- model or client version strings
- a token or turn counter

If any of these renders differently on a later request, content already sent has been edited, and the reasoning after that point is dropped or the request fails.